**How to build the DCF Inputs tab with the initiating-coverage skill**

The initiating-coverage skill belongs to the equity-research plugin in Anthropic's anthropics/financial-services GitHub repository. In Step 7 of its Task 2 (Financial Modeling), Claude is told to build a DCF Inputs tab, where DCF stands for discounted cash flow. The tab prepares inputs for the valuation, which is carried out later in Task 3.

1. Set up the columns. The template covers only the projection years, 2025E through 2029E.
2. Enter EBIT (earnings before interest and taxes) and the tax rate for each year.
3. Derive NOPAT, net operating profit after tax, from those two rows.
4. Add depreciation and amortization (D&A).
5. Subtract capital expenditures (CapEx).
6. Subtract the change in net working capital (NWC). The result is unlevered free cash flow (FCF).
7. Record four terminal year metrics for the final projection year, which is 2029E in the template: revenue, EBITDA (earnings before interest, taxes, depreciation and amortization), EBIT and unlevered FCF.

The template looks like this, with X characters as placeholders and parentheses on the subtracted rows:

```
DCF INPUTS              2025E   2026E   2027E   2028E   2029E

EBIT                    XX      XX      XX      XX      XX
Tax Rate                X%      X%      X%      X%      X%
NOPAT                   XX      XX      XX      XX      XX

Add: D&A                XX      XX      XX      XX      XX
Less: CapEx             (XX)    (XX)    (XX)    (XX)    (XX)
Less: Chg in NWC        (XX)    (XX)    (XX)    (XX)    (XX)

UNLEVERED FCF           XX      XX      XX      XX      XX

Terminal Year Metrics:
  2029E Revenue         $X,XXX
  2029E EBITDA          $XXX
  2029E EBIT            $XXX
  2029E Unlevered FCF   $XXX
```

The skill's color coding applies across the model: blue text for hardcoded inputs, black for formulas and calculations, and green for links to other sheets.